# Decision guide: SigV4 or a workspace API key for Claude Code on Claude Platform on AWS

Claude Code can authenticate to Claude Platform on AWS, the Anthropic-operated Claude API billed through AWS Marketplace, in two ways. Pick the one that fits how your team manages access.

| Method | How Claude Code authenticates | Where the credential comes from |
|---|---|---|
| AWS credentials with SigV4 | As an IAM principal | The standard AWS credential chain |
| Workspace API key | With a long-lived key | Generated in the AWS Console |

**Does the job run in CI or automation?** SigV4 handles this case through a role. Give the runner an IAM role with permission to invoke the Anthropic service and set `AWS_REGION`. The credential chain picks up the role automatically.

**Would you rather not manage federated AWS credentials?** A workspace API key is useful here. Generate it in the AWS Console under **Claude Platform on AWS → API keys**, then set it:

```bash
export ANTHROPIC_AWS_API_KEY=your-workspace-api-key
```

Claude Code sends the key as `x-api-key`. A key from a separate Claude Console organization won't work.

**Are both present on one machine?** The key wins. It takes precedence over SigV4, so Claude Code ignores any AWS credentials in the environment while `ANTHROPIC_AWS_API_KEY` is set.

**How should the key be stored?** It is a long-lived secret, so handle it like any other production credential. The `env` block of the Claude Code user settings file is a convenient place for it, because that scopes the key to your machine without exporting it globally.